Before spending time on a long debugging effort, a developer can get a first pass over error patterns and a set of hypotheses to investigate. Typical questions at this stage include "Why might this Redux selector return undefined sometimes?" and "Here's a test failure from CI. What could be causing it?" Anthropic's October 2025 article "Fix software bugs faster with Claude" suggests putting such questions to Claude.ai, the free web interface, as the first step.